**Some of my projects came through the Claude Desktop export with their files and some didn't. What decides it?**

The folder's location and size decide it. A Claude Desktop on third-party (3P) export moves a project's files only if the project's folder is directly inside the **Projects** folder of your Claude files folder, by default `~/Claude/Projects`, and holds no more than 10,000 files and folders. If you chose more than one folder there for a project, only the first folder's files move. Even in a folder that qualifies, hidden files and symbolic links stay behind, and some files arrive under another name, such as `CLAUDE.md.txt`. For other folders, copy them yourself and choose them again, or ask your administrator to copy your data.